**Q: Do I have to install Claude Code on my dev box myself before connecting from Claude Desktop over SSH? My home directory there is pretty small, too.**

You don't need to install it yourself. The first time you connect to a remote machine for an SSH session, Claude Desktop installs Claude Code and a helper program in `~/.claude/remote/` on that machine.

The small home directory is worth checking, though. The remote home directory needs about 1 GB of free space, and it has to sit on a file system that isn't mounted `noexec`. If your home directory on the dev box has less room than that, or its file system is mounted `noexec`, it doesn't meet the requirements for a Claude Desktop SSH session.